**Require this organization in Claude Desktop** is a switch in the Enterprise Admin Console, found under **Desktop sign-in** at **Organization settings > Desktop 3P > Connection**. It removes **Not now** from the **Switch and restart** prompt that Claude Desktop shows to users who also belong to an organization without the admin console. Once it's on, the prompt appears the next time the app starts or the user signs in, and the user can't dismiss it. Browsers aren't affected.